**I'm building a small dashboard for my team's Claude batch jobs. Will it list only the batches I submitted, or everyone's?**

The boundary is the Workspace, not the individual submitter. In the Message Batches API, each Message Batch (a group of Messages API requests processed asynchronously) is scoped to a Workspace in the Claude Console. Your dashboard can view every batch created within the Workspace its request runs in, along with the results of those batches. If the whole team creates batches in one Workspace and the dashboard's requests run there too, it sees them all. Batches created in a different Workspace fall outside that scope, so check which Workspace each job uses before relying on the list.